**Questions and answers about Snowflake Cortex Code for Claude Code**

*Which marketplace plugin sends Snowflake work from Claude Code to Cortex Code?*
The plugin is named Snowflake Cortex Code, and it appears in the Claude plugin marketplace on claude.com.

*In which direction do prompts travel?*
They start in Claude Code and go to Cortex Code. Claude Code is where the Snowflake prompt originates, and Cortex Code is where it is executed.

*Does the plugin route prompts automatically?*
Yes. Its marketplace listing says that Snowflake prompts are routed automatically from Claude Code to Cortex Code for execution.

*Does the Snowflake Cortex Code plugin offer anything for code review?*
It does. Code review is one of the two purposes that its slash commands serve, a slash command being a command typed with a leading slash. The other purpose is task delegation.

*What skills come with it?*
The listing names skills for routing, run, and setup. These are provided in addition to the slash commands.

*How can the two component types be told apart?*
Code review and task delegation belong to the slash commands. Routing, run, and setup belong to the skills. A user looking for code review in this plugin would therefore look among its slash commands, while a user looking for setup would look among its skills.